An event planner preparing a sponsor presentation wants to know how many ready-made looks she can pick from and what they are called, so she can mention a couple to her client before the meeting.

The theme-factory skill in Anthropic's anthropics/skills repository offers 10 pre-set color and font themes. They are Ocean Depths, Sunset Boulevard, Forest Canopy, Modern Minimalist, Golden Hour, Arctic Frost, Desert Rose, Tech Innovation, Botanical Garden and Midnight Galaxy. Each one is shown in the skill's `theme-showcase.pdf`, so she and the client can see them before deciding, and each is specified in full in the `themes/` directory. Once she picks one by name, its colors and fonts can be applied to the presentation.